**Which bottlenecks did Claude Code help Base44 with?**

Three are named in the description of Base44's Code w/ Claude 2026 session, "From one person to 80: Scaling a hypergrowth engineering org with Claude Code." The first was ramping new engineers, which mattered because Base44 absorbed a wave of them after Wix acquired it. The second was compressing the experiment-and-validate cycle, the loop of trying something and checking whether it works. The third was "keeping the lights on as the surface area grew." According to the description, Claude Code is what kept the Base44 team moving through all three of these different bottlenecks.